If you are worried about someone else and are unsure how to raise the subject or support them, you can call on that person's account even though you are not the one in distress. Guidance for concerned loved ones is part of what crisis helplines provide, and these are the same helplines that appear among Claude's crisis support resources. When the situation involves a medical emergency, an active injury or immediate physical danger, contact emergency services instead, such as 911 in the US and Canada or 112 in much of Europe.